A freelance Ruby developer named Tomás looks after a small publisher's Claude setup. Every administrative change means either clicking through web pages or assembling an HTTP call himself, and he would like a third way that fits into his scripts.

Anthropic's Admin API, the interface for managing an organization, has been available in beta in the Ruby SDK since an announcement on Aug 26, 2026. In that SDK, and in the Python, TypeScript, C#, Go, Java, and PHP SDKs, it is found under this path:

```
client.beta.organization
```

Tomás can manage the organization from there instead of writing raw requests or working by hand in the Claude Console. The ant CLI offers the Admin API as well, so the same two chores can be avoided from the command line. The beta is for API accounts.